`Notice: the worktree <path> for this session no longer exists...` is what Claude Code prints on stderr in non-interactive `claude -p` runs and the Agent SDK when a resumed session's git worktree, its isolated checkout, was removed. The notice can also read `was partly removed...`. Claude Code prints it and continues the session without isolation, as an interactive resume does when the worktree directory is gone.